**When does Claude Platform on AWS usage actually get charged, and will it come as a separate invoice from Anthropic?**

It lands on your AWS bill. Claude Platform on AWS, the Anthropic-operated Claude platform that you reach through your AWS account, bills through AWS Marketplace. Your usage is expressed in Claude Consumption Units (CCUs), which are metered every hour, and the invoice comes monthly in arrears, meaning you pay after the usage has happened.

Because of that timing, there is nothing to buy up front. A CCU is a unit for measuring usage and is not a prepaid credit, so you hold no CCU balance that can run down and you make no CCU commitment.